**Worked example: calling `/v1/messages` from curl with an `ant` login**

Suppose you have logged in with `ant auth login`, using Anthropic's `ant` CLI, and want to send a raw HTTP request to the Claude API with that OAuth credential. The command `ant auth print-credentials` hands the credential to other programs, and its `--access-token` flag prints just the bare token.

```sh
curl https://api.anthropic.com/v1/messages \
  -H "Authorization: Bearer $(ant auth print-credentials --access-token)" \
  -H "anthropic-version: 2026-10-21" \
  -H "content-type: application/json" \
  -d '{"model": "claude-opus-5-6", "max_tokens": 1024, "messages": [{"role": "user", "content": "Hello"}]}'
```

The request asks `claude-opus-5-6` for up to 1024 tokens. Three details in its headers deserve attention.

First, the token travels in `Authorization: Bearer`. An OAuth token does not belong in `x-api-key`, so a curl or httpx script written for an API key needs its header changed, and substituting a new value into the old header is insufficient.

Second, the `--access-token` flag is required. Without flags, `print-credentials` emits the whole credentials JSON, and a header built from that output leads to an empty response or an HTTP/2 protocol error. With the flag, the command always reads the named or active profile, even when `ANTHROPIC_API_KEY` is set in the shell.

Third, the call sends no OAuth beta header, which matches Anthropic's published curl example. The Python and TypeScript SDKs do add one when authenticating with an OAuth or federation token. If your raw call comes back with a 401, try including it:

```sh
-H "anthropic-beta: oauth-2025-04-20"
```